**Headers for archiving a session thread on Bedrock. Which ones are mandatory?**

Neither of the two Anthropic headers is mandatory. The Archive Session Thread endpoint of the beta Managed Agents API on Amazon Bedrock accepts `anthropic-version`, an optional string, and `anthropic-beta`, an optional array of beta names. Anthropic's example request sends both, with these values:

```
anthropic-version: 2026-10-21
anthropic-beta: managed-agents-2026-04-01
```

That example request also carries AWS authentication, separate from these two headers: it is signed with AWS SigV4 and includes an `x-amz-security-token` header holding the AWS session token.